Henrik, a market analyst, has one agent gathering facts, checking them and writing the final brief, and he wants to split these jobs among specialists. The Python breakouts of the Agent SDK workshop (anthropics/agent-sdk-workshop) supply six pre-built sub-agents, which are helper agents with one role each. All six run on the haiku model.

- `researcher` gathers info on a focused question.
- `summarizer` condenses long content into key points.
- `classifier` categorizes or routes items.
- `verifier` fact-checks specific claims.
- `writer` polishes rough notes into clean prose.
- `procedure_runner` walks through checklists step by step.

Henrik picks three in `config.py`. Because `researcher` and `verifier` need the `knowledge` tool category, he enables that group of tools too:

```python
SUBAGENTS = ["researcher", "verifier", "writer"]
TOOL_CATEGORIES = ["knowledge"]
```